**Adding Claude to meetings on the Enterprise plan**

When members of a Claude Enterprise organization want Claude in their meetings for note-taking, artifact creation, and task delegation, the custom role setting to grant is Claude Meetings, which is in beta. Bringing Claude into a meeting that has external guests is handled by a second setting, Meetings with external guests. An admin editing a custom role decides on each of these two capabilities, and the choices apply only to members set to the "Custom" role.